A team building a maintenance assistant for factory technicians wants to keep thousands of equipment manuals available to Claude. Some manuals are huge scans, and several internal apps will upload their own documents. The team needs to know how big one upload can be and how much room there is overall.

The Files API on Claude Platform stores uploads so that Messages API requests can reference them by `file_id`. Two limits apply. A single file can be at most 500 MB. Total storage is 1 TB per organization, so the company's apps within one organization share that amount.

For this project, a 620 MB scan is too large to upload as one file, while a 300 MB manual is within the file size limit. To plan against the 1 TB total, the team can record `size_bytes`, which the Anthropic Python SDK (0.124.0 or later) returns on the object from `client.files.upload`.